A tool that Claude requested but that never ran is an expected outcome in the C# SDK's beta tool runner for the Claude API if the loop body changed the runner's state during that turn. A state change hands the turn over to your code. The runner neither executes the requested tools nor adds the assistant message and tool results to its history, so both messages must come from you or the conversation cannot advance. Two methods trigger this handover in C#: `PushMessages()` and `SetParams()`.